A data platform administrator at a logistics firm has spent months deciding which teams can see which tables in Databricks. Now a colleague wants to let Claude ask questions of that data, and the administrator wonders whether an AI agent would be able to read tables that its user was never granted.

According to the Claude marketplace listing for the Databricks Genie connector, the answer is no. The listing says that Unity Catalog permissions, the access rules that decide who may query which data, are always enforced. As a result, both users and agents can query only the data they are allowed to access. When Claude sends a question through the connector and Genie searches the data and writes SQL, those same permissions apply, so the administrator's existing grants still set the limit on what can be queried.